# Glossary of outage terms in Inference hooks

These entries apply to Inference hooks, the Claude Enterprise feature that holds prompts, tool calls and (in beta) uploaded files until an AI security server chosen by the organization answers allow or deny.

**Verdict.** The server's answer to a check: allow or deny.

**Circuit breaker.** The mechanism that stops enforcement once webhook failures attributable to the AI security server are sustained. An organization has one breaker. Failed file checks, prompt checks and tool call checks all feed it, and a trip ends checking of every kind. In shadow mode, no error counts toward it.

**Trip notification.** The notice that administrators receive in the claude.ai notification center when the breaker trips.

**Trip activity.** The `inference_hooks_circuit_breaker_tripped` entry in the organization's Activity Feed. Each trip produces one entry, however many requests it affects. The entry is written only if the Compliance API is enabled for the organization. A security team or vendor can alert on it from existing monitoring, for example a SIEM that ingests the feed.

**Automatic recovery.** Anthropic's check on whether a tripped server works again. It begins 3 minutes after the trip and runs only while no Inference hooks setting has changed since then. A valid verdict resets the breaker and enforcement resumes. A deny works as well as an allow. Any other outcome leaves the breaker tripped, and the checks go on.

**Test request.** The background request that automatic recovery sends, at most about once per minute, with no user request behind it. It takes the form of a prompt. A server built only for file checks therefore still has to return a valid verdict to it, or the breaker will not reset on its own.